**Q: We don't have Capital Group or any research provider hooked up. I figure the prep doc will carry a "pending" line for it?**

It won't. With no research platform connected, the /pre-meeting skill of Claude for Financial Advisors leaves it out of the doc entirely: nothing on the Data Note's Sources line, no "— pending" or gap line, and no action item to find or add research. A topic you named still goes in as a talking point, written from the household's own sources and your question. In that case Claude is told to say once, in chat, that this is where a research platform such as Capital Group's would be read and none is connected. If you have already said you don't have it, Claude doesn't raise it.